The author of a remote MCP server finds that sign-in fails somewhere in the handshake, and he cannot tell at which step.

`mcpdo`, the experimental MCP Inspector connection client, can trace it:

```bash
mcpdo connect my-server --oauth-debug
```

Every OAuth step is written to stderr in the `[oauth]` trace format of the Inspector CLI, with tokens, codes and secrets redacted. The flag also changes how the command runs. Sign-in happens in the foreground before the `mcpdod` daemon dials the server, so the command blocks even when there is no TTY, which matters if he runs it from a script. Its scope is limited to `connect`: a token refresh that the daemon performs later does not show up in the trace.